# How to report Claude API usage for one model and one service tier

Anthropic's Admin API includes a Messages Usage API, which reports an organization's token usage over time. Its address is `usage_report/messages` under `https://api.anthropic.com/v1/organizations`, and it requires an Admin API key from the Claude Console (format `sk-ant-admin...`). These steps use Python with the `requests` library.

1. Choose the window. Send `starting_at` and `ending_at` in the format `%Y-%m-%dT%H:%M:%SZ`. Snapping both to the start of the day aligns them with bucket boundaries.
2. Narrow by model. `models[]` is an array query parameter, so its value is a list, such as `["claude-sonnet-5-5"]`.
3. Narrow by tier. `service_tiers[]` is also an array, and `["standard"]` keeps only standard-tier usage.
4. Set `bucket_width` to `"1d"` for one time bucket per day, and send all of these parameters in one request.

```python
import os
from datetime import datetime, time, timedelta
import requests

end = datetime.combine(datetime.utcnow(), time.min)
params = {
    "starting_at": (end - timedelta(days=7)).strftime("%Y-%m-%dT%H:%M:%SZ"),
    "ending_at": end.strftime("%Y-%m-%dT%H:%M:%SZ"),
    "models[]": ["claude-sonnet-5-5"],
    "service_tiers[]": ["standard"],
    "bucket_width": "1d",
}
headers = {
    "anthropic-version": "2023-06-01",
    "x-api-key": os.getenv("ANTHROPIC_ADMIN_API_KEY"),
}
response = requests.get(
    "https://api.anthropic.com/v1/organizations/usage_report/messages",
    headers=headers, params=params, timeout=30,
).json()

for bucket in response["data"]:
    print(bucket["starting_at"][:10], len(bucket["results"]))
```

5. Read the answer. The top-level `data` list holds the time buckets, and this seven-day window yields seven daily ones. Every bucket carries a `starting_at` timestamp and a `results` list with the usage figures. The first ten characters of the timestamp are the calendar date, which is why the loop slices with `[:10]`.